`pg_restore` loads a self-hosted Claude Managed Agents backup into a test database on Kubernetes, and it must have the same major version as your database server. First, connect to the `postgres` database as a database administrator and create the target:

```sql
CREATE DATABASE <database>_restored OWNER <role>;
```

Then change the database in your connection string to `<database>_restored`, substitute the paths of your backup and backup key, and run:

```bash
age -d -i cma-backup.agekey cma_server-<old-version>.dump.age \
 | PGSSLMODE=require pg_restore -d '<connection-string-for-restored-database>' --no-owner --exit-on-error
```